**How do I stream a reply from Claude in Ruby?**

*I'm new to the Claude API and want output to show up gradually. Which method do I call in the Ruby SDK?*

Call `client.messages.stream`. It is the streaming entry point in the Claude API Ruby SDK, and it accepts the ordinary message parameters: the model, a token limit and the conversation.

```ruby
stream = client.messages.stream(
  model: :"claude-opus-5-6",
  max_tokens: 64000,
  messages: [{ role: "user", content: "Write a haiku" }]
)
```

In this example the model name is written as a Ruby symbol. The returned `stream` object carries helpers for consuming the response, including `stream.text` for pieces of text and `stream.accumulated_message` for the finished message.